After moving part of its tutoring app to a different Claude model, an education team wants to see spend per model. The developer has been multiplying token counts by hand in a notebook.

The Get Cost By Dimension endpoint in the Claude API does the breakdown for her. It is in beta, lives at `GET /v1/organizations/analytics/cost`, and needs the header `anthropic-beta: analytics-usage-cost-2026-08-24` with an Admin API key or a key that has the `read:analytics` scope. Adding `group_by[]=model` fills `group.model` on each row with a model name such as `claude-opus-5-5`. The name comes in the form the `models[]` filter accepts, so she can send it back as `models[]=claude-opus-5-5` to look at that model alone.

Without the grouping, `group.model` is null. It can also be null on grouped rows whose cost isn't attributed to a specific model, such as code execution or some flat fees.